**Bringing a Claude Code background session into your terminal**

To work with a Claude Code background session from the current terminal, attach to it. A session whose ID is `7c5dcf5d` is reached like this:

```bash
claude attach 7c5dcf5d
```

On Claude Code v2.1.290 or later, a portion of a running session's name can stand in for the ID. The full syntax of the command is `claude attach <id|name>`.